**No `document` blocks in my request, yet Claude returns a 400 about citations**

*Older codebase. We send `search_result` blocks with citations on and still use `output_format`. I believed the conflict only concerned documents and the new parameter.*

The conflict is wider than that. The Claude API returns a 400 error whenever structured outputs are requested and citations are enabled on any user-provided document. Both `document` blocks and `search_result` blocks count as user-provided documents, and both parameter names count as structured outputs: the current `output_config.format` and the deprecated `output_format`. Your request matches on each side.

The reason is structural. Citations need citation blocks interleaved with the text output, and the strict JSON schema constraints of structured outputs leave no room for that. Disable citations on those blocks or drop the format parameter.